**Decision guide: when the Learning Commons Knowledge Graph comes up short**

The file `learning-commons-kg.md`, part of the `k12-lesson-plan-creation` skill in anthropics/k12-teacher-skills, says what to do when the Learning Commons Knowledge Graph is missing or returns too little.

**Are the Knowledge Graph tools available?** If they are, calling them in Step 2 is required, and skipping them counts as a critical failure. If they are not, the file is skipped and SKILL.md Step 2 supplies the fallback. A math lesson is then drafted from best knowledge and carries the footer "Generated without the Learning Commons Knowledge Graph. Standards and misconceptions reflect general best practice."

**Did a code search with `find_standard_statement` return nothing?** The probable cause is a code format that does not match the graph's. Switch to keyword search, read the real `code` values in the results to learn the format, and use it to retry the code search.

**Did the results come from the wrong grade band or course?** Count the attempt as a miss. Spend the remaining attempts on different keywords, such as the course name, the era or the standard family, and do not fall back early.

**Have 3 calls to `find_standard_statement` produced no usable standard?** Stop searching. Use the best-matching standard from training knowledge for the grade and topic, and add the partial-coverage footer to the lesson plan.

**Did `find_misconceptions_for_standard(caseIdentifierUUID, subject="Mathematics")` return no results?** Draft 3 misconceptions from training knowledge. When results do exist, take the 3 most relevant and keep only the student behavior and the teacher move, reworded.